Drivers for a delivery fleet type free-form notes after every shift. The operations developer maintains three brittle keyword scripts: one looks up past notes about a problem, one suggests related repair articles, and one flags notes unlike the usual ones. All three miss that "grinding when I stop" and "brakes are noisy" describe the same thing.

Text embeddings suit all three jobs. An embedding represents text as numbers so that semantic similarity can be measured, and search, recommendations, and anomaly detection are typical applications. Anthropic has no embedding model, so a Claude Platform developer uses an outside provider such as Voyage AI by MongoDB. In Python:

```python
import voyageai

vo = voyageai.Client()
notes = ["Grinding when I stop", "Brakes are noisy"]
result = vo.embed(notes, model="voyage-4", input_type="document")
```

`result.embeddings` holds two vectors of 1024 floating-point numbers each, ready to compare.